**`max_tokens: 0` during a long async wait**

Setting `max_tokens: 0` on a resent request keeps the prompt cache alive during a long wait with async tools in the Claude Messages API. A wait begins when Claude calls the wait tool while a tool call is running, and a wait that outlasts the cache's lifetime loses the cache. Before the cache expires, send the previous request again with `max_tokens: 0`. The previous request is the one that Claude answered with the wait call. Some requests can't use `max_tokens: 0`, so the technique isn't always available.